**We upgraded our on-prem cluster, and now Workload Identity Federation exchanges with the Claude API fail. Our issuer uses pasted-in keys. What's the likely culprit?**

Suspect a JWKS key mismatch first, since it is the most frequent Kubernetes-side reason for a failed exchange. The JWKS is the key set that Anthropic validates token signatures against. Pasted keys mean that your federation issuer is in `inline` mode, where you must update them whenever the cluster rotates its service account signing key. Rotation is rare and typically happens during cluster upgrades. Fetch the current keys from inside the cluster:

```bash
kubectl get --raw /openid/v1/jwks
```

Then update the federation issuer using the contents of the returned `keys` array, leaving off the outer `{"keys": [...]}` wrapper.